# Worked example: one background subagent in Claude Code, start to finish

Priya is in an interactive Claude Code terminal session with default settings, and her project defines a `test-runner` subagent. She types:

```text
Use the test-runner subagent to fix failing tests
```

The subagent starts in the background, and she goes on working in the main conversation.

A minute later a permission prompt appears in her main session, naming `test-runner` as the requester. The command isn't one she wants run, so she presses Esc. That denies the single tool call and leaves the subagent running. A second prompt arrives, and she approves only that call. She avoids a grant for the rest of the session, because Claude Code would apply such an answer session-wide, her main conversation included.

She asks whether the tests are fixed. Claude replies that the subagent is still running. Results from a background subagent come in as a completion notification on a later turn, and Claude reports them only once it has that notification.

When `test-runner` succeeds, its row in the subagent panel under the prompt input is removed immediately. Priya isn't using screen reader mode, so the footer shows `/tasks to see subagents` for 30 seconds. She runs `/tasks` in that time and finds the subagent marked done, below the tasks still in progress. Pressing `Enter` opens the transcript.

The entry lasts 30 seconds, or longer had she messaged the subagent. A detail view left open stays open at completion. If `test-runner` had failed or been stopped, it would have left the list.